Retirement timing for a Claude model can depend on who runs the platform, since partner-operated platforms decide their own schedules. A developer looking for context awareness (tracking of the remaining context window) should note that one of its two models has already been retired on platforms Anthropic operates. That retired model is Claude Sonnet 4.5.